**Q: Session blocked, org settings not loading, cause is `Anthropic asked it to retry shortly`. Anything to fix on my end?**

The recommended step is to wait and try again. Claude Code gives the same advice for three causes when it can't load organization settings that must load before a session starts: `timed out`, `Anthropic returned an error`, and `Anthropic asked it to retry shortly`.

If you're looking at the `Claude Code can't start this session yet` dialog, let it retry. It closes and your session starts once the settings load. If your command exited instead, as it does in non-interactive mode and background sessions, run it again later. When the problem keeps happening, check status.anthropic.com.